A `user.message` event in Claude's Managed Agents can't carry `search_result` blocks, the content type that wraps your documents with a source and title. Managed Agents takes these blocks in tool results only, and a `user.custom_tool_result` event is one example of such a result. The Messages API is more permissive on this point, since it allows the same blocks both in tool results and as top-level content of a user message.